**Separating paid speed from the rest of the gain**

Hedged requests and keep-alives can shorten waits on the Claude API, and both add to the bill. Once a lever like these has been measured, a reader needs to see how much of the speed-up required spending. One configuration answers what is achievable without exceeding current cost, and another answers what is achievable up to the cost limit. Comparing their seconds, quality, cost per task and run counts shows the return on the added money. This pair, the two side-by-side results, leads the hand-back of such latency work.